**OpenAlex connector: account and cost**

The OpenAlex connector for Claude, which searches the OpenAlex index of scholarly research, is used by signing in with an OpenAlex account. The account is free. After sign-in, the connector runs on the user's own API budget. That budget includes $1 of usage per day at no charge, and more is available through prepaid usage or a plan.